**Downloading only paired-end RNA-Seq data without a prompt**

To fetch just the paired-end RNA-Seq FASTQ files of a GEO study with no interactive selection, a user of the nextflow-development skill in Anthropic's bio-research plugin works in two steps. First, the `groups` command of `sra_geo_fetch.py` shows the study's sample groups by data type and layout. Then the chosen group name, here "RNA-Seq:PAIRED", is passed straight to the `download` command through its `--subset` option.

```bash
# Review sample groups first
python scripts/sra_geo_fetch.py groups GSE110004

# Download only RNA-Seq paired-end data
python scripts/sra_geo_fetch.py download GSE110004 -o ./fastq \
    --subset "RNA-Seq:PAIRED" --parallel 6
```